`claude --teleport` continues a Claude Code cloud session on your own machine. The same action is available from inside a running session as `/teleport`. Teleporting is one of the ways Claude Code moves sessions between mobile, web, desktop and terminal, and it lets you switch contexts between local and cloud sessions.

```
claude --teleport
```